Devon contributes to a small studio's private game repository on GitHub. He can merge code, and he wants the check that lists missing approvers to be mandatory, so that teammates stop relying on his reminders in chat.

That check is Claude Approvals, which reports on each GitHub pull request who still has to approve. Permission to merge into the default branch lets Devon add the policy file at `.claude/approvals.yml`, but making the check required is a separate step with its own conditions. Requiring the **Claude Approvals** check needs admin access to the repository on GitHub. A private repository also needs a paid GitHub plan.

Since the studio's repository is private, both conditions apply. Devon asks the studio owner, who has admin access, to confirm that their GitHub plan is paid and to be the one who requires the check.